Each Friday, Nikolai pastes a long prompt into Claude Code to produce the weekly changelog, then pastes a template from another file, then explains the helper script. The pieces are scattered across his notes.

A skill packages them together. In a project's `.claude/skills/` directory, each skill is a folder with a `SKILL.md` file plus any supporting files it needs. Nikolai makes a folder for his changelog skill, writes the instructions in its `SKILL.md`, and places the template and script beside it.

There are two ways the skill then runs. He can invoke it with `/skill-name`, typing the skill's own name after the slash, or Claude can invoke it when it matches the task to the skill. Both routes are open by default, and frontmatter in the skill can restrict either one.